**`status` and `paused_reason` on `anthropic_beta_deployment`**

`status` is a read-only attribute of the Anthropic Terraform provider's `anthropic_beta_deployment` resource. It shows `paused` after the API pauses the deployment, and `paused_reason` holds the reason. The API does this when a run fails in a way that retrying won't fix, such as when the deployment's environment or vault was archived or deleted. Terraform doesn't resume the deployment. You fix the cause and then unpause it.